An `enabled` entry in `configs` is valid or invalid depending on the driver class that receives it. In the beta browser toolset of Anthropic's Python and TypeScript SDKs, a driver class can accept the enabling of a member (one browser operation, such as `read_console`) in two cases: the class implements that member, or the class overrides `execute`. When neither is true, the setting is a configuration error. The same `configs` value can therefore be fine for one class and an error for another.